Choosing between an Oregon and a Belgium cluster forces a global load balancer to terminate TLS and read the whole JSON body when `"region": "us-west1"` is available only inside an MCP tool call. Copying the region into an HTTP header removes the need to parse the body for routing. The client does this automatically, sending `Mcp-Param-Region: us-west1`, once the server annotates the parameter with `x-mcp-header`. That motivation is given in SEP-2243, a Final Model Context Protocol proposal for Streamable HTTP created 2026-02-04, which does not include later protocol changes.